**Ruby 3.2, 3.4 and 3.4.9 in the Ruby SDK's automated checks**

Three Ruby versions appear in the automated checks for the Anthropic SDK for Ruby. Ruby 3.4.9 is the one on which formatting is checked. Linting happens on Ruby 3.4. The tests run on whichever Ruby 3.2 release is newest. These are the versions that CONTRIBUTING.md gives for the GitHub CI of anthropics/anthropic-sdk-ruby.